Reviewing streaming code for the Claude Messages API, a developer can ask two questions. Does the code lean on the message accumulation and error handling that the SDK already provides? Does it recognize that one message may be made of several blocks, such as `thinking`, `text` and `tool_use`, and that only text offers a resume point, because thinking and tool use blocks can't be recovered in part? These questions match the two best practices for stream error recovery, named "Use SDK features" and "Handle content types".